**An `error` event midway through a strict tool call on a thread**

On a Claude API message thread, a stream can deliver part of a strict tool call and then end with an `error` event. That is what a schema mismatch looks like there once some of the call has been sent. Threads can also retain a response whose structured output didn't match, and the remedy is to open a new thread without that response. Both behaviors are thread-specific forms of `schema_enforcement_failed`, a stop reason on models later than Claude 5.5.